Making a site, publishing it, changing its wording and handling domains each map to named tools in one Claude plugin. Creation uses `instant_website`, and going live uses `publish_website`. Rewording relies on the pair `read_website` and `edit_website`. For domains, `check_domain` answers whether a name is free, while `connect_domain` brings in one the user owns. Together with `my_websites` and `website_details`, these make up the eight tools of Instant Website by WeInc.